# How to give every user a ready-made project in Claude Desktop on 3P

Administrators of Claude Desktop on third-party platforms (3P) can prepare projects, each with instructions for Claude, and add them to the projects of every user. The feature needs Claude Desktop 20.10192.0 or later.

1. **Update the devices first.** A version earlier than 20.10192.0 doesn't recognize the `managedProjects` key.
2. **List the projects in `managedProjects`.** The key holds an array, and each entry carries an `id`, a `name`, a `description`, and `instructions`:

```json
{
  "managedProjects": [
    {
      "id": "release-notes",
      "name": "Release notes",
      "description": "Draft release notes in the company's format",
      "instructions": "Write one short paragraph for each change, and name the team that made it."
    }
  ]
}
```

3. **Check the result on a device.** The project appears under **Projects**. It is not one shared object, because every user receives a separate copy on their own device.

A task is a conversation in the Claude tab where Claude has more tools than in a chat. In every task inside the project, Claude receives the text of `instructions`, so a user working in **Release notes** doesn't have to restate the format each time.

One project is available without writing an entry by hand. In the in-app configuration window, open the **Add** menu of **Managed projects** and choose **Ask your org**. In that project, Claude answers questions about your organization, drawing on the connectors that the user has turned on.